`relaunchEnforcementHours` sets the window before Claude Desktop requires a restart in third-party (3P) deployments. Version v1.46388.1, released 2026-09-04, raised its default from 1 hour to 24 hours and made the key settable from device management. One precedence rule matters: a device-management profile that sets any app-behavior key wins over a served value for this key. Such a profile should therefore set `relaunchEnforcementHours` as well.